**Troubleshooting: unexpected identifiers in Claude usage and cost reports**

This entry applies to the legacy Usage and Cost API for Claude Console organizations (`/v1/organizations/usage_report/messages` and `/v1/organizations/cost_report`).

**Symptom: `api_key_id` is `null` although the report is grouped by API key.**
Someone probably ran requests from playground in the Claude Console. Playground usage, like usage from the legacy Anthropic Workbench that preceded it, has no API key associated with it. The field stays `null` even when it is the grouping dimension.

**Symptom: some results have `workspace_id` set to `null`.**
That is how the default workspace is represented. Both usage and costs attributed to the default workspace carry a `null` workspace ID, so keep these results in totals and label them as the default workspace.

**Symptom: the usage report names a service account nobody created.**
An ID of the form `svac_...` can be an Anthropic-managed service account. Usage from some Claude Managed Agents sessions is reported under it, and it is not listed alongside the service accounts your organization creates.

**Symptom: code execution is missing from the usage report.**
The usage endpoint excludes code execution. Look in the cost endpoint, where the charges are grouped under the description `Code Execution Usage`.

**Symptom: the latest hour is empty or smaller than expected.**
Reporting lags behind traffic. Usage data typically arrives within about 30 minutes of a request completing, and longer delays are possible. A time bucket that ended in the last 30 minutes or so may be incomplete or empty until its usage lands, so query it again later.